**Q: Sketching my data model for Claude Managed Agents. Which resource stands for my product, which for a person using it, and where do that person's third-party logins go?**

Model the product as an `agent` resource and each end user at the level of the `session` resource. A user's logins go in a vault, which is the collection of credentials associated with one end user. The design works because the vault reference is a per-session parameter: you supply it when you create a session, so one `agent` can serve Alice in a session that references her vault and Bob in a session that references his. Vaults are in beta, like the rest of this setup, under the beta header `managed-agents-2026-04-01`.